**Manage allowed sites** is a command in the **⋮** menu of the browser panel in Claude Desktop's built-in browser. Selecting it lets a user review the sites they have allowed. That list matters under the Manual permission setting, where Claude asks before acting on a site for the first time unless the site has already been allowed.